**`superseded` after a late server key**

The `superseded` flag marks an MCP App widget copy in Claude as older than a sibling in the `BroadcastChannel` election, so that it disables itself. With the delayed-key fallback, where the widget announces a temporary key after a timeout, the flag is not final. If the server's election key shows up after that timeout, the widget adopts it, recomputes `superseded` against the peers it has already heard from, and announces again so siblings update their view of it. Recomputing may flip the instance back to live.